The SDK's thread helper handles refusals on message threads for you. Message threads are a beta of the Claude Messages API (header `message-threads-2026-08-12`) in which the server stores a conversation so that later requests send only new messages. After a response with `stop_reason: "refusal"`, the thread should not be continued. The right step, which the helper takes, is to start a new thread that leaves out or rephrases the turn that led to the refusal. Code that manages threads without the helper has to apply the same rule itself, using a new request with `"thread": {"type": "create"}`.